**Custom tool permission policies: server, you, and your application**

Permission policies were added to custom tools in Claude Managed Agents on December 9, 2026. Under `auto`, the server checked each call. Under `always_ask`, you approved each call yourself. In either case the application had one duty: run only the calls that were allowed. The release also changed API responses, which began reporting `always_allow` for any custom tool without a policy. Because of that new value, users of the `ant` CLI needed to update it before running `ant apply` again.